**Q: What's "caption voice drift"?**

It is a failure mode named in the gotchas file of the canva-creator skill, which belongs to Anthropic's Small Business plugin. The file warns that when 12–20 captions are drafted in one pass, the tone tends to drift. Early captions follow the voice markers in the brief, meaning its descriptions of tone, while later ones slip into generic marketing copy. Owners, the file says, notice immediately.

In its example the brief asks for "warm, conversational." Post 1 fits: "Our handmade candles are the perfect summer gift 🌿". Post 10 reads "Elevate your ambiance with our artisanal fragrance collection.", which the file labels corporate drift.